**Addresses copied from a mail client into self-hosted Managed Agents settings**

Text copied out of a mail client can arrive with a person's name attached, as in `Dana Lee <dana@example.com>`. Strip it down to `dana@example.com` before saving it in the settings of a self-hosted Claude Managed Agents server, which wants the bare `local@domain` shape with no display name. If the name is left in, the log carries the error `must be one plain email address`. Removing the name and restarting the server is the fix.